When a web app built on the Zoom Meeting SDK times out while joining a meeting, or the browser is restricted from reaching Zoom, a developer needs a short path to the cause. The partner-built Zoom plugin for Claude, which helps plan, build and debug Zoom integrations, has a document for this case. It lives in Anthropic's knowledge-work-plugins repository on GitHub, among the plugin's Meeting SDK web references, and its title is "Web: Joining Meeting Timeout / Browser Restriction".